The setup checklist of the assistant-ui × Claude Managed Agents quickstart ends with three checks. The "golden turn" starts by dragging `sample_data/sales.csv` onto the composer and sending *Summarize the attached spreadsheet*; a file card should appear, then an Allow/Deny gate on the first `bash` command. The checklist suggests denying once with a note to watch the opus agent adapt, then allowing the next command. Asking "Chart revenue by month." should render a `show_chart` card inline. Reloading mid-conversation should restore history, the settled gates and the sidebar title.